A developer at a logistics firm maintains an internal warehouse app that was built years ago on OpenUI5, entirely in JavaScript. Her team has agreed to move the codebase to TypeScript, and she wonders whether a coding agent could take on the conversion so that she does not have to rewrite each file by hand.

The Claude plugin marketplace lists a plugin made for this job, called UI5 TypeScript Conversion. It is a SAPUI5 / OpenUI5 plugin for coding agents such as Claude, and its stated purpose is to convert JavaScript-based UI5 projects to TypeScript. Her app fits that description, since the plugin names both SAPUI5 and OpenUI5 and starts from JavaScript projects.

She can find the listing at claude.com/marketplace/plugins/ui5-typescript-conversion, which offers an install option and a link to view the plugin's source.